Java 17 or later is the requirement for Anthropic's client-side MCP helpers in Java, which is stricter than the Java 8 support of the base SDK. The helpers convert Model Context Protocol (MCP) types for the Claude API when you run your own MCP client. They ship apart from `com.anthropic:anthropic-java`, so the build lists a second dependency, `com.anthropic:anthropic-java-mcp`. A Gradle example at version 3.27.0:

```kotlin
implementation("com.anthropic:anthropic-java:3.27.0")
implementation("com.anthropic:anthropic-java-mcp:3.27.0")
```